When different retention rules could apply to a trial's records, the investigator should follow whichever has the longest period, since that is the most conservative one. A protocol should also spell out the length of time the investigator maintains all study records. Both instructions come from "Study Records Retention" (10.1.9.2) in a template for NIH-funded Phase 2 and 3 trials conducted under an Investigational New Drug (IND) or Investigational Device Exemption (IDE) application. Anthropic includes that template as `FDA-Clinical-Protocol-Template.md` in the clinical-trial-protocol skill of its anthropics/healthcare repository on GitHub.